A team building an internal model picker needs to know which Claude models can show a "thoroughness" slider, both for direct calls and for hosted agents. The slider maps to the effort parameter, which controls how many tokens Claude spends. On the Claude API, one list serves the Messages API and Managed Agents alike:

- Claude Fable 5.2, 5.1 and 5
- Claude Mythos 5.2, 5.1 and 5, plus Claude Mythos Preview
- Claude Opus 5.6, 5.5, 5, 4.8, 4.7, 4.6 and 4.5
- Claude Sonnet 5.6, 5.5, 5 and 4.6
- Claude Haiku 5.5

The picker writes to `output_config.effort` for Messages API requests and to `effort` on the agent's model object for Managed Agents. This list is specific to the Claude API; other platforms, such as Amazon Bedrock, have their own.